Every time her company plans a study for a new catheter, a regulatory associate keeps two browser tabs open and fills a spreadsheet by hand: one column for comparable devices already on record, another for studies that look like the one she is planning.

Those two lookups are part of what the Clinical Trial Protocol Draft Generation demo skill does in Claude. The skill reviews OpenFDA and ClinicalTrials.gov for predicate devices and similar trials as it works toward an initial phase 2 or 3 protocol draft for a new medical device or investigational drug. She gets it by uploading the `clinical-trial-protocol-skill` ZIP file as a skill in Claude.ai, or by installing it in Claude Code. It is a sample meant for customization, and she should review its README.md file before she uses it.